Ten minutes before a leadership meeting, Mei asks Claude Tag where the deal with a regional bank stands. Claude Tag is Claude added to her account's channel as @Claude, and it answers from the connected customer relationship management (CRM) record and from what the team has said in the channel. The answer looks complete, and she is about to forward it to her vice president.

One check comes first: the last activity in the CRM record. A recent call, such as one from yesterday, may not be logged yet. If Mei's colleague spoke with the bank yesterday afternoon and the record's last activity is from the week before, the record does not yet reflect that call. She looks at the last activity before passing the answer on.